A warehouse worker walks into a law school clinic with a folder of letters and a phone full of missed calls about money he supposedly owes. The third-year student meeting him needs a way to sort out the situation. The clinic has set up Claude for Law School Clinics, the legal-clinic plugin from Anthropic's claude-for-legal GitHub repository, and its `/client-intake` skill has an intake template, a practice-area question file, named `consumer.md`.

Five topics make up `consumer.md`: debt type, who is contacting the client, documentation, whether anything has been filed against the client, and timeline. In this interview, the calls go to the question of who is contacting him, and the folder of letters goes to documentation. The template sets out the questions in the order to ask them, and the plugin's output is a draft for the student to analyze and an attorney to review.